**Surely `medium` means `medium`? I assumed effort levels were a fixed scale shared by Claude Fable 5 and Claude Fable 5.1.**

They share names, not amounts. Effort is the setting that trades off intelligence, latency, and cost, and a given level name does not correspond to the same quantity of thinking from one model to another. So `medium` on Claude Fable 5.1 is not a copy of `medium` on Claude Fable 5, and a level chosen from tests on Claude Fable 5 isn't automatically the right one after upgrading.

Repeat the effort sweep on Claude Fable 5.1: start at the default, `high`, then run `low`, `medium`, `xhigh`, and `max` against your own evals and choose from the new results.